**Q: My store has only Shopify connected. That's enough for cash-flow-snapshot, right?**

Yes. In the cash-flow-snapshot skill from Anthropic's Small Business plugin, Shopify on its own is enough to run a forecast, since for a commerce business it is often the largest inflow. The skill uses orders, read with `list-orders`, as the inflow, together with payout timing.

One part may not work: the payout read may fail because the connector's scopes exclude Shopify Payments. If that happens, the skill tells Claude to ask you, the owner, for your payout schedule and to model from that. Claude is told never to infer a lag.